`"auto_mode_block"` and `"auto_mode_no_verdict"` are the two auto mode categories of `claude_code.safety_event`, the OpenTelemetry event sent only by Claude Code v2.1.307 through v2.1.311. The first means that the auto mode classifier blocked the tool call. Its detail attribute is `classifier_category`, such as `"data_exfiltration"`, which requires `OTEL_LOG_TOOL_DETAILS=1`. The second means that no usable classifier verdict existed, for example after a failed request, and its detail attribute is `reason_code`. Claude Code v2.1.312 and later don't send safety events at all.